**Questions and answers: the `age` backup key for self-hosted Claude Managed Agents**

*Why is the pre-upgrade database backup encrypted?*

A dump of the self-hosted Claude Managed Agents database contains the complete session history in plain text. The upgrade procedure therefore pipes the dump through `age`, an encryption tool, using a backup key. Version 1.4.0 or later of `age` is required.

*What if there is no backup key yet?*

Two commands create one. The first writes the private key, and the second writes the matching public key:

```bash
age-keygen -o cma-backup.agekey
age-keygen -y cma-backup.agekey > cma-backup.agepub
```

*Where does each file belong?*

The public key, `cma-backup.agepub`, stays in the directory where the backup command runs, because that command reads it from there. The private key, `cma-backup.agekey`, is stored separately from the backups. A restore is impossible without the private key.

*Can the same output file name be used again?*

No. `age` overwrites a file that already exists, so each backup needs a name that isn't in use. The pattern is `cma_server-<old-version>.dump.age`, where `<old-version>` is the number of the release being replaced. An upgrade from 0.14.0 produces `cma_server-0.14.0.dump.age`.

*The command printed an error but left a file behind. Is that file good enough?*

It is not. Any error at all means that the backup is unusable. Fix the cause and make the backup again before going further with the upgrade. A backup can also be tested to confirm that it loads.

*Does every upgrade need this backup?*

A patch release, in which only the third number changes, has no migration, so the backup can be skipped. Other upgrades include a migration, a database schema change that can't be undone, and rolling back might require restoring the backup.